**Q: A developer is leaving on Friday. If I delete them from our organization in the Enterprise Admin Console, is their Claude Code access fully shut off?**

Not by that action alone. Taking someone out of the organization leaves their access to your provider or gateway unchanged. Removal is the last of three steps, done in this order:

1. **Cut their access to your provider or gateway.** Also take the step that matches how they sign in, such as revoking their sessions at your identity provider.
2. **Have them sign out** by running `claude auth logout` in their terminal. If they can't run it, continue anyway.
3. **Remove them from the organization.**